**The Databricks Plugin for Claude: An Overview**

The Databricks plugin is listed in the Claude plugin marketplace as a collection of Databricks skills. Its listing names eight areas that those skills address: the CLI, Apps, Lakebase, Model Serving, Lakeflow Jobs, Spark Declarative Pipelines, Declarative Automation Bundles (abbreviated DABs), and classic-to-serverless migration.

Alongside the skills, the plugin contains two other kinds of component, slash commands and hooks.

*Slash commands.* There are two. The `/setup` command configures authentication for the Databricks CLI. It begins with an install check, then creates a profile, and ends by verifying the result. The profile can use OAuth, a PAT or a service principal, and it can be at the workspace level or the account level. The `/doctor` command is a read-only health check that looks at the CLI, the profiles and the validity of authentication, which it tests via one API call. Adding the argument `full` extends the check to compute and recent job failures.

*Hooks.* Each hook is tied to a moment at which it runs, and the plugin includes three:

| Hook | When it runs |
|---|---|
| SessionStart | When a session starts |
| UserPromptSubmit | When a prompt is submitted |
| PostToolUse | After a tool call |

The three component types divide up as follows. Skills cover Databricks subject areas, from Lakebase to the move from classic to serverless. The commands handle setting up CLI authentication and checking on it. The hooks run at the start of a session, at prompt submission and after tool calls.